Tightening a 10-minute recording into a 2-minute cut is one of the jobs a user can hand to Claude in a chat. Smaller jobs work the same way: trimming a clip, cutting a section by quoting the transcript, or taking out silences and filler words. These requests apply to videos in Tella, a recording and sharing tool, and they are made possible by the Tella connector in the Claude marketplace.